**Q: I heard tasks t18 and t19 in the single-agent-loop-kit support-desk eval came from gaps spotted during the as-tool run and haven't been tried on a real model. Is that so?**

That is right on both counts. At the check-in after the baseline in the 2026-10-09 as-tool example run in anthropics/single-agent-loop-kit, the session found two gaps in the eval. No task had the serial number arriving on a second turn, and no task covered a serial number that does not exist. The person went ahead without them, so the run is scored on t01 to t17 only. Those two cases are now tasks t18 and t19, and the run's README says they have not been run on a real model.